**Q: Someone on my team insists Claude's code sandbox is completely free now. We use it only to crunch numbers, no web tools. Are we off the hook?**

No, your teammate dropped the condition. On February 17, 2026, code execution on the Claude API became free when used with web search or web fetch. Running it with neither tool, as you do for number crunching, is standalone usage, which is priced separately, so check the code execution pricing details for your case. An app that pairs code execution with the web search tool or the web fetch tool is the situation the change covered. Anthropic's reason for using sandboxed code execution at all was that it improves model capability and token efficiency.